In the Claude Code terminal (the command-line interface, or CLI), `ultrathink` is a keyword that a user types into the prompt. On supported models, it raises the turn in which it is typed to xhigh effort. The change lasts for that one turn only: the effort setting of the session is left as it was, so later turns go back to whatever level the session was already using.